Claude Cowork, Anthropic's product for handing tasks to Claude, includes a built-in browser. Whenever a task requires opening a site, reading a page or filling a form, Claude opens this browser in the Cowork side panel rather than using the user's own, and the user keeps working meanwhile. It requires no installation and stays separate from the user's browser, logins and tabs.